**Q: Which Slack scopes and secrets does the claude-quickstarts Managed Agents bridge need?**

In the Slack app, open OAuth & Permissions and add two Bot Token Scopes: `app_mentions:read` and `chat:write`. Add `im:history` as well if the bot should handle direct messages. Then click Install to Workspace and copy the bot token, which starts with `xoxb-`.

Two values from Slack go into the bridge's configuration:

| Value | Where to find it | Variable |
|---|---|---|
| `xoxb-…` token | OAuth & Permissions, after install | `SLACK_BOT_TOKEN` |
| Signing Secret | Basic Information | `SLACK_SIGNING_SECRET` |

Both belong in the `.env` file created with `cp .env.example .env`.